**Q: Can I cap what each person spends through the project and tag part of the Usage and Cost Analytics API?**

No, that's a different API. To set a spend limit on each member, use the Spend Limits API.

The reports by claude.ai project and project tag in the Usage and Cost Analytics API (beta, Claude Enterprise organizations only) tell you about usage and cost. You'd use them to see which projects cost the most, or to charge work back to a code that's stored in a project tag, a key-value label such as `cost_code` set to `CC-4410`. When the goal is a per-member limit and not a breakdown of spend, the Spend Limits API is the tool that fits.